**Comparison: script versus subagent in StockPilot forecasting**

The `forecasting` skill from the StockPilot workshop (Code with Claude 2026, Workshop W5) offers an inventory agent two methods of forecasting demand for a SKU.

| | Path A: code execution | Path B: subagent |
|---|---|---|
| Who computes | The main agent, using a bundled script | The `forecaster` callable agent |
| What is passed in | SKU and horizon as arguments | SKU, product flags and horizon, without history rows |
| Context | One Bash call, about 200 tokens | Analysis in the subagent's own window, then a small JSON reply |
| Season boundaries | The rolling mean lags the turn | Preferred when the horizon crosses one |

Path A runs a script of roughly 20 lines:

```bash
python .claude/skills/forecasting/rolling_mean.py SKU-0057 14
```

Path B exists because detecting seasonality and promo effects takes the whole 90-day history, around 90 rows per SKU, and that much data would crowd the rest of the task out of the main agent's context. The rows need not be sent, since the forecaster can reach the same `/mnt/user/data/` through Bash and compute over them itself.

The skill's seasonal calendar shows where those boundaries fall. It expects 1.3–1.6× baseline for footwear, packs, rain shells and trekking poles in Mar–May, and 1.5–2.0× for tents, sleeping, stoves and water filtration in the Jun–Aug peak. Insulated apparel, optics and headlamps lift in Sep–Oct, promos are heaviest in Nov–Dec, and Jan–Feb has the lowest volume.

Path B depends on `callable_agents`, described in the skill as a research-preview feature. When it is unavailable, the agent falls back to an inline rolling mean and sets `confidence ≤ 0.55`, so that the reorder-policy skill escalates to human review instead of auto-ordering on an unvalidated figure.